The closing suggestion in a Claude API sandbox-restriction message may point to a sandbox with full or unrestricted network access. Developers using Claude Managed Agents (beta, header `managed-agents-2026-04-01`) should not act on it. Under `unrestricted` networking, anything held in the sandbox is able to leave. When code in a `limited` cloud sandbox receives one of these 400 or 403 errors, the recommended fix keeps the networking mode as it is and moves the affected Claude API calls out of the sandbox.